**Decision guide: call the Claude API yourself, or use an agent product?**

Start by asking who should run the agent loop, meaning the repeated cycle of requests and tool use that makes up an agent's work.

**You want to send each request and handle each response.** Choose from the tools for calling the Claude API directly: the `ant` CLI, a client SDK, or one of the libraries. For application code, Anthropic's client SDKs are general-purpose Messages API clients in Python, TypeScript, C#, Go, Java, PHP, Ruby, and Rust (beta). Every one of them has an idiomatic interface and type safety, and each has streaming, retries, error handling, and OpenTelemetry tracing built in.

**You want the loop, tool execution, and runtime supplied.** Three higher-level products provide those pieces:

| Need | Product |
| --- | --- |
| Hand coding tasks to Claude | Claude Code, an agentic coding tool |
| Build an agent that runs in a process you operate | Claude Agent SDK |
| Have agents run in Anthropic's managed infrastructure | Claude Managed Agents |

Between the Claude Agent SDK and Claude Managed Agents, the deciding question is where the agent runs: in your own process or on Anthropic's infrastructure.

Picking Claude Managed Agents does not mean giving up the client SDKs. Those SDKs cover Claude Managed Agents along with the Messages API and most of the Admin API, so a Go or Ruby team can use its usual client for that product.